The Anthropic Python SDK, installed with `pip install anthropic`, authenticates from the job environment in a GitHub Actions job set up for Workload Identity Federation (WIF). Its client reads `ANTHROPIC_FEDERATION_RULE_ID`, `ANTHROPIC_ORGANIZATION_ID`, `ANTHROPIC_SERVICE_ACCOUNT_ID`, `ANTHROPIC_WORKSPACE_ID` and `ANTHROPIC_IDENTITY_TOKEN_FILE`, so the script passes no API key and manages no tokens. A Claude API request to `claude-opus-5-6` is written the ordinary way:

```python
import anthropic

client = anthropic.Anthropic()

message = client.messages.create(
    model="claude-opus-5-6",
    max_tokens=1024,
    messages=[{"role": "user", "content": "Hello, Claude"}],
)
print(next(block.text for block in message.content if block.type == "text"))
```